**Keeping documents and chats on one topic together in Claude**

Someone who wants a set of documents, background context, and related conversations with Claude kept in one self-contained place should use a project. The chats held there form a separate history, and the uploaded material goes into a knowledge base that belongs to that workspace. No paid subscription is required, because projects are open to all Claude users, though an account on the free plan is limited to creating five of them at most.